**I'm new to custom skills for Claude. How did the Cookbook's Financial Analyzer example learn to handle a new industry like healthcare?**

The change is an edit to a script inside the skill. The Claude Cookbook custom skills notebook adds a `'healthcare'` entry to the `BENCHMARKS` dictionary in `interpret_ratios.py`. Four ratios (`current_ratio`, `debt_to_equity`, `roe` and `gross_margin`) get thresholds rated excellent, good, acceptable and poor. The fifth, `pe_ratio`, uses undervalued, fair, growth and expensive.

```python
'healthcare': {
    'current_ratio': {'excellent': 2.3, 'good': 1.8, 'acceptable': 1.4, 'poor': 1.0},
    'debt_to_equity': {'excellent': 0.3, 'good': 0.6, 'acceptable': 1.0, 'poor': 1.8},
    'roe': {'excellent': 0.22, 'good': 0.16, 'acceptable': 0.11, 'poor': 0.07},
    'gross_margin': {'excellent': 0.65, 'good': 0.45, 'acceptable': 0.30, 'poor': 0.20},
    'pe_ratio': {'undervalued': 18, 'fair': 28, 'growth': 40, 'expensive': 55}
}
```

The notebook then uploads the skill's folder as a new version.